**How to fill in a study-room booking form with browser use**

These steps suit an application that sends `browser_toolset_20260801`, the Claude API's browser use tool, to a supported model such as `claude-sonnet-5-5`. The executor is your code that carries out each call in your browser.

1. **Open the page.** For a `navigate` call, load the booking URL and reply with a short text acknowledgment. Add a `browser_state` block if the tab's URL or title changed as a result.

2. **Collect references.** Two members tag elements with references such as `[ref_2]`. `find` takes a natural-language `query`, for example `"room size dropdown"`, and suits one known control. `read_page` returns the accessibility tree as text and shows how the form is built.

3. **Pick the right filter.** With no `filter`, `read_page` lists every visible element, and `"interactive"` keeps only the visible interactive ones. A checkbox below the viewport shows up only with this input:

```json
{ "filter": "all" }
```

4. **Bring the control into view.** `scroll_to` needs only a `RefTarget`, the element-reference form of a target. Its sibling `scroll` needs a `CoordinateTarget` (a viewport position) plus a `scroll_direction` of `"up"`, `"down"`, `"left"`, or `"right"`.

5. **Set the values.** `form_input` addresses an element by `RefTarget`, never by coordinate, and sets its value directly. The room-size select accepts the option's value or its visible text. The "whiteboard needed" checkbox takes a `boolean` such as `true`. In general, `value` may be a `string`, `number`, or `boolean`.

6. **Stop for consent.** If the form requires accepting terms, have a human confirm. Make that check in the executor before each call, because one turn can carry several calls.